Before a call with a client in Austin, an outside lawyer wants a quick picture of the state's AI law: whether it applies yet, who enforces it and what a violation costs. The AI Governance Currency Watch, a reference file in Anthropic's AI Governance plugin (anthropics/claude-for-legal), has an entry for the Texas law TRAIGA.

According to that file, with status as of May 2026, TRAIGA came into force on January 1, 2026. The Texas Attorney General has exclusive enforcement. Penalties run $10K–$200K per violation, and there is a 60-day cure period. The file warns that AI law moves faster than model training data, so the lawyer should confirm these figures with the Texas Attorney General (texasattorneygeneral.gov), the source it names, before repeating them.